Approving an AI use case for deployment carries legal consequences, so a non-lawyer must explicitly confirm that an attorney has reviewed it before receiving an APPROVED result. Claude is to learn the user's Role from the `## Who's using this` heading of the practice profile, and when it reads Non-lawyer, to give that warning, ask about attorney review, and stop unless the answer is a clear yes. A CONDITIONAL result is exempt from this check. The rule comes from the use-case-triage skill in the ai-governance-legal plugin, in the anthropics/claude-for-legal repository.